A real-estate listing tool in Python has Claude fill in property records through a function call. After the developer switched tool arguments to arrive live, one record was saved with fields missing, and no exception was raised anywhere.

The switch was `eager_input_streaming: True` on the tool definition, which streams a tool's input as it is generated. With it enabled, the Claude API server no longer validates the input. The Python SDK uses a tolerant parser, and for malformed JSON it can return a silently truncated object. Only JSON that it cannot parse at all raises `ValueError`.

A parse that succeeds therefore does not prove that the input is complete. In a manual streaming loop built on `client.messages.stream(...)`, take the message from `stream.get_final_message()`, pick out the blocks whose `type` is `tool_use`, and validate each parsed input against the tool's `input_schema`, including its `required` fields, before running the tool.